How can a log tell that today's discarded piece of reasoning is the same one reported three turns ago? The developer of an astronomy observation planner on Claude Sonnet 5.5 needs a key for deduplication.

The block itself supplies it. With preserved thinking in `drop_block` mode, the Claude API reports each dropped block as an `input_transformations` entry with a `path`. He follows that `path` to the block in the request body he sent, then keys a `thinking` block by its `signature` and a `redacted_thinking` block by its `data`:

```python
def block_key(block):  # the block that the entry's path points to
    if block["type"] == "redacted_thinking":
        return block["data"]
    return block["signature"]
```

A set of these keys per conversation separates newly dropped blocks from repeats. The `path` alone will not do, since it shifts when history is truncated or compacted.